**Environment scopes and channel rules in Claude Tag**

The scope on which a Claude Tag environment (a shared sandbox configuration for Claude's Slack sessions) is chosen decides its reach:

- **Channel**: only that channel's sessions change.
- **Workspace**: it covers every channel in the workspace where no environment has been chosen.
- **Slack page**: it covers every workspace.

A channel rule handles a fourth case, covering only channels whose names match a pattern such as `inc-*`. The rule goes ahead of the setting on the workspace or **Slack** page it's for.